# Questions teams ask before trying Claude Code

**What is Claude Code?**
It is a coding agent. Given a repository, it reads the code, edits files, and runs commands.

**Do I have to work in a terminal?**
No. The terminal is one option. Claude Code is also built into Claude Desktop, and it runs in supported IDEs.

**Will it take destructive actions without telling me?**
Claude Code asks for confirmation before it performs an action that is potentially destructive.

**Is it only for writing new code?**
No. Claude Code is designed for the whole software development lifecycle, from exploring an unfamiliar codebase to shipping and maintaining production code. The five stages, in order, are Discover, Design, Build, Deploy, and Support and scale.

**How much configuration do the common tasks need?**
The Claude Help Center describes ten tasks that developers most frequently use Claude Code for, including fixing a failing test, understanding unfamiliar code, triaging a stack trace, and writing tests. Nine of them need no configuration. The exception is issue-tracker integration, used to work an issue end to end, which requires a one-time MCP connector setup. MCP is the open standard that connects the tracker, and the setup is done in `.mcp.json`.

**Does "no configuration" mean no prerequisites at all?**
Not quite. Refactoring with a plan requires switching to plan mode by pressing Shift+Tab until the mode indicator shows "plan." Reviewing a pull request requires an authenticated GitHub CLI, which you get by running this command once:

```
gh auth login
```